Bundle targets are how the Claude Tag API represents attachments. The object is `beta_claude_tag_bundle_target`, on `beta/organization/claude_tag/bundles/targets`, and each one records a single Bundle attached to a single Slack channel or Slack workspace. A Bundle is attached to a given channel or workspace at most once. The API is in beta and available to Claude Enterprise organizations only.